Where does the request stop? That is the question to answer when a connector for an MCP tunnel in Claude Enterprise fails to add or lists no tools. Begin with the tunnel client's connection, then confirm that **Tunnels** in the same organization includes the tunnel. Next make sure a certificate is in place, match the URL's subdomain to a route, and finish with the URL's path. This ordered walk follows the connector's request path point by point.